The `data` field in a List Session Thread Events response holds the events of the requested thread. It is an optional array whose items are `BetaManagedAgentsSessionEvent` objects, and the array is ordered by each event's `processed_at` value. This applies to the beta Managed Agents route `GET /v1/sessions/{session_id}/threads/{thread_id}/events` on the Claude API, where `data` sits beside the `next_page` cursor.